**Q: When would a PE team reach for the `ai-readiness` skill, and what do I say to invoke it?**

Three occasions are named for the `ai-readiness` skill in the private-equity plugin of Anthropic's anthropics/financial-services repository: quarterly portfolio reviews, annual planning, and deciding which companies get AI investment first. Its description lists these trigger phrases:

- "AI readiness"
- "AI opportunity scan"
- "where should we deploy AI"
- "AI across the portfolio"
- "AI quick wins"
- "which portcos are ready for AI"

"Portcos" is shorthand for portfolio companies. A request such as "where should we deploy AI" during annual planning matches both a listed trigger and a listed use.